**Citation tiers in AI use case triage**

Triage of an AI proposal usually stays high-level, but a classification sometimes depends on a regulation, statute, rule, directive, standard or piece of guidance. For those cases, the `use-case-triage` skill in the ai-governance-legal plugin (from Anthropic's claude-for-legal repository) sets a firm rule for Claude: every such citation carries a tag. No untagged regulatory citation may appear in the triage reasoning, the explanation of a red line, or the list of conditions. The skill's reason is that a bare reference such as "Art. 22(1)" is exactly where a fabricated pinpoint slips past the reader.

Citations drawn from the model's own knowledge fall into one of three tiers.

The `[settled]` tier covers stable, well-known statutory and regulatory references that are unlikely to have changed. The skill's examples are GDPR Art. 22 as a concept and the existence of Regulation (EU) 2024/1689 as the EU AI Act. These still need verifying before anyone certifies them, at lower priority.

The `[verify]` tier covers citations that are real but should be checked: specific delegated or implementing acts, regulator guidance, standards, effective dates, thresholds and post-2023 amendments.

The `[verify-pinpoint]` tier covers pinpoint citations, meaning specific article numbers, annex references, subsection letters and paragraph numbers. The skill ranks these as the highest fabrication risk and says they should always be verified against a primary source. It notes that EU AI Act article numbers shifted during consolidation, so each pinpoint cite to the Act belongs against the Official Journal text.

Claude is told never to strip or collapse the tags. The tiering shows where the real verification work lies, because, in the skill's words, "a reader who verifies everything verifies nothing."